**Q: If I add `"!docs/**"` to one rule, are the docs exempt from my entire Claude Approvals policy?**

A: They aren't. In a rule's `paths` list in `.claude/approvals.yml`, a pattern that starts with `!` takes the matching files out of that rule only. Any other rule whose patterns match those files still matches them. A rule also can't consist of exclusions alone: it needs at least one pattern with no `!`.

```yaml
  - purpose: "Everything outside docs takes two people."
    paths: ["**", "!docs/**"]
    verdict: { claude: comments, seats: 2 }
  - purpose: "Docs take one person."
    paths: ["docs/**"]
    verdict: { claude: comments, seats: 1 }
```

Keep the double quotes around the `!` pattern, because Approvals refuses a file that has an unquoted `!` item.